**Questions for an advisory firm considering Claude for Financial Advisors**

*Does the product match the work the firm wants help with?*
Claude for Financial Advisors, from Anthropic, has ready-made workflows for meeting prep, follow-ups, compliance checks and updates to the CRM (the firm's customer relationship management system). It works by connecting Claude to tools the firm is already running.

*Who gives the advice to clients?*
The advisor does. Anthropic frames the arrangement as Claude doing "the heavy lifting" while the human advisor gives the advice.

*Will the firm's own tools connect?*
Anthropic's webinar "Inside Claude for Financial Advisors" lists this among its topics: which of a firm's tools connect today.

*How does a team begin using it?*
The product includes a guided setup meant to get the team up and running, and the same webinar shows how it does so.

*Where can the firm see the product explained?*
The webinar is available on demand. Anthropic presents it as a walkthrough of two things, namely how Claude for Financial Advisors works and how to get a firm started.

*Was there an incentive tied to a date?*
Yes. Anthropic's page for the webinar announced a usage credit, granted one time, for advisory firms that set up a new Claude Enterprise plan by September 30. As worded, the offer depended on the plan being new and on its being set up by that date.